**Q: I'm new to writing protocols and have been trying the clinical-trial-protocol skill from Anthropic's life-sciences repository. How does it plan to report things like blood pressure and heart rate?**

Those measures fall under vital signs in the skill's safety analysis plan (subsection 9.4.4), which summarizes them in three ways. First, it gives the mean and standard deviation (SD) at each time point. Second, it gives the mean change from baseline with a 95% confidence interval (CI). Third, it counts outliers, meaning the frequency of values outside normal ranges. As examples of outlier thresholds, the skill offers systolic blood pressure (SBP) >180 mmHg and heart rate (HR) >120 bpm.